An engineering manager named Adaeze runs a six-person group that builds an application for NetSuite. A colleague forwarded her a link to a Claude add-on, and before she asks anyone to try it, she wants to know whether it was made for people like her team and what it claims to improve.

The link points to the NetSuite SuiteCloud plugin on the Claude marketplace, which names two audiences: SuiteCloud developers and SuiteApp teams. According to the marketplace listing, the plugin helps those users "create accurate, secure, and maintainable code and project artifacts." The claim therefore covers project artifacts as well as code, and it names three qualities: accuracy, security and maintainability. Those words are the listing's own description of the plugin. Adaeze can compare her group's work with the two named audiences and use the three stated qualities as the points to check during a trial.